**Create a Memory Store and List Memory Stores (Claude API beta)**

Create a Memory Store and List Memory Stores are two operations in the Claude API beta reference that share one path, `/anthropic/v1/memory_stores`. A memory store is the resource that memories are nested under. The HTTP method separates the two operations: POST creates a store, and GET lists the stores.

```
POST /anthropic/v1/memory_stores
GET /anthropic/v1/memory_stores
```